`Allow direct messages` is the Claude Tag toggle that governs DMs with Claude in Slack, group DMs included. Organizations that handle protected health information (PHI) should turn it off on any plan, so that every interaction happens in channels, where the channel controls and deletion controls apply. A one-to-one DM from a member who has connected a Claude account runs on that account, with the member's personal connectors. Turning the toggle off has a limit: members' own connectors can still be used in channels.